Three ID prefixes appear on the sample Workspace returned by List Workspaces (`GET /v1/organizations/workspaces`) in the Claude API: `wrkspc_` starts the `id`, `ekey_` starts the `external_key_id`, and `uprof_` starts the `user_profile_id`. Timestamps appear in `created_at` and `archived_at`. Geo values are grouped under `data_residency`, which contains `allowed_inference_geos`, `default_inference_geo` and `workspace_geo`. The remaining fields in that sample are `compartment_id`, `display_color`, `name`, `tags`, and `type`, whose value is `"workspace"`.